**Q: What happens, start to finish, when I ask "Who are we missing at acme.io?"**

That question triggers the buying-committee workflow in the Common Room plugin's account-research skill, which has five steps:

1. List the known contacts at the account with commonroom_list_objects, getting title, Spark persona, scores and recent activity. Spark is one of the research sources in Common Room.
2. Map those contacts to buying roles.
3. Name the gaps against the roles the deal needs.
4. Find candidates for each gap.
5. Save the chosen ones, once you approve the names.

The first step filters contacts by the organization. Candidates in the fourth step come from Prospector contacts at the account's domain.